`stopped` is one value of `result.type` on `workflow_run.status_ended` in Claude Managed Agents (beta), and it has two possible causes. Either the agent stopped the dynamic workflow run, or the session was archived; the event gives no way to tell these apart. `error` is the value for a run that couldn't finish, and it alone comes with `result.error`. The event has no `error` field at its top level. A stopped run's `result` is just this:

```json
{"type": "stopped"}
```